**`PermissionRequest` and `PermissionRequestHookInput` (Claude Agent SDK, Python)**

`PermissionRequest` is the hook event that allows hook callbacks to handle permission decisions programmatically. Its input type, `PermissionRequestHookInput`, names the tool requesting permission in `tool_name` and gives that tool's parameters in `tool_input`. The optional `permission_suggestions` list contains permission updates suggested by the CLI. `agent_id` and `agent_type` are also optional and are present when the hook fires inside a subagent.

```python
class PermissionRequestHookInput(BaseHookInput):
    hook_event_name: Literal["PermissionRequest"]
    tool_name: str
    tool_input: dict[str, Any]
    permission_suggestions: NotRequired[list[Any]]
    agent_id: NotRequired[str]
    agent_type: NotRequired[str]
```